**An edit with the same number before and after**

Gwen maintains a script that posts Claude admin changes to her game studio's team chat, and it skips any entry whose before and after numbers match. Yesterday an administrator swapped one permitted project folder for another, and nothing was posted.

The script reads the Compliance API activity feed at `GET /v1/compliance/activities`. Edits to the Claude Desktop folder lists used by "Allow only the folders on the list" are recorded as update type `claude_desktop_allowed_folders_changed` (`ClaudeDesktopAllowedFoldersChanged`) in the `updates` array of a `ClaudeOrganizationSettingsUpdated` activity.

Folder counts can stay the same across such a change. That happens, for example, when one folder replaces another or when a folder is made read-only. Equal counts in `previous_value` and `current_value` therefore do not mean that the lists are untouched, and Gwen should drop the equality filter for this update type.